Ten minutes of clicking around the Claude Console hasn't turned up the value that a developer at a stargazing app needs. A colleague editing the AWS KMS key policy asked for the identifier of the sky-guide workspace, so that the key can be restricted to it.

The value is the workspace's compartment ID, which a workspace-limited key policy for Anthropic CMEK uses to name the workspaces allowed to use the key. It is on the Data retention page:

1. Open https://platform.claude.com/data-controls/retention in the Claude Console.
2. Choose the sky-guide workspace from the dropdown menu at the top.
3. Copy the **Compartment ID** shown under **Encryption key**.

The dropdown decides which workspace the page shows, so check it before copying. A Claude Enterprise organization works differently: it has one compartment ID, copied from its key on the Data and privacy page in claude.ai.